**Q: We already manage Claude Desktop for our staff in the Enterprise Admin Console. Do the Claude add-ins for Excel, PowerPoint, Word, and Outlook have to be managed somewhere else entirely?**

No. An organization that manages Claude Desktop from the Enterprise Admin Console can manage Claude for Microsoft 365, the Office add-ins you listed, from the Enterprise Admin Console too. Your organization meets that condition. Managing the add-in this way has its own requirements, along with steps for admins and for members, so review those before you plan the setup.